An infrastructure assistant has Claude edit configuration files and run validation commands. Whenever a file is missing or a command times out, an exception ends the whole run, and the operator starts over by hand.

The Claude API has a shape for reporting such failures, and it is the same for the bash tool (`bash_20250124`) and the text editor tool (`text_editor_20250728`). The application catches the failure and returns a `tool_result` block with the error text in `content` and `is_error` set to `true`:

```json
{
  "type": "tool_result",
  "tool_use_id": "...",
  "content": "File not found: config/app.yaml",
  "is_error": true
}
```

The `tool_use_id` identifies the tool call being answered. Both tools are client-executed, so this block is how Claude learns what went wrong and gets the chance to recover.